If a remote server implements more of the Model Context Protocol specification than tools, those other features are not currently usable through a direct Messages API connection. Tool calls are the single supported piece. This is one of the limitations of the MCP connector, the beta Claude Platform feature that reaches MCP servers without a separate client.